Add Federation Rule Workspace is a beta endpoint of the Claude API, called as `POST /v1/organizations/federation_rules/{federation_rule_id}/workspaces`. It enables a workload identity federation (WIF) rule for a workspace. The rule is identified in the URL path, and the workspace is identified by `workspace_id` in the JSON request body. Callers authenticate with an OAuth access token that has the `org:admin` scope, because the endpoint does not accept Admin API keys.